**Applying to the Cyber Verification Program with an Anthropic account**

The Anthropic account route to the Cyber Verification Program (CVP) is for people who use Claude, Claude Code, or the Claude API directly through Anthropic. It has four steps:

1. Sign in to the Verification Portal (portal.anthropic.com/programs) with an Anthropic account. Anyone without one creates it and sets up billing.
2. Choose "Cyber Verification Program" from the list of programs.
3. Click "Apply" and complete the application.
4. Accept the terms and submit.